The SDK's tool runner is the wrong base for an agent that uses async tools on the Claude Messages API. Async tools (Claude Opus 4.8 and newer models) let an application answer a slow call with a running result, a `tool_result` with `status: "running"`, and deliver the outcome later. The runner fails at both parts of that pattern. It treats Claude's call to the `wait` tool as a call to an unknown tool and answers with an error such as `Error: Tool 'wait' not found`, and a tool function has no way to return a running result. Write the tool loop by hand and call the Messages API directly.